**Choosing a system prompt by distance from Claude Code**

To pick a system prompt in the Claude Agent SDK, compare the planned agent with Claude Code itself. Ask whether it writes code inside a repository and whether a human follows its streaming output and steers what it does. As those answers drift toward no, a self-written prompt becomes the better fit. When the product is a coding tool in a CLI or IDE style with a person guiding it, the match is close, and the starting point to use is the `claude_code` preset.